**Container egress rules and the loopback exception**

Egress rules are network restrictions on the container that hosts the browser for Claude's browser toolset (beta, Python and TypeScript SDKs). They can block link-local addresses, including the cloud metadata address `169.254.169.254`, and private network ranges. They matter even when a URL policy screens `navigate` calls, because a clicked link or a redirect can still lead to those addresses. It can also lead to loopback (`localhost`, `127.0.0.1`), and rules enforced outside the container can't block loopback.